**I thought `agent_toolset_20260401` was all or nothing. My GitHub reviewer in Claude Managed Agents shouldn't search or fetch from the web. Do I have to drop the whole toolset?**

No. Each tool in `agent_toolset_20260401` can be switched off by name through the toolset's `configs` list. Give the tool's `name` and set `enabled` to `False`. In the Python SDK, this `tools` value for `client.beta.agents.create` disables `web_search` and `web_fetch` and sits next to the GitHub MCP toolset:

```python
tools=[
    {
        "type": "agent_toolset_20260401",
        "configs": [
            {"name": "web_search", "enabled": False},
            {"name": "web_fetch", "enabled": False},
        ],
    },
    {"type": "mcp_toolset", "mcp_server_name": "github"},
],
```

The `mcp_toolset` entry refers to a server named `github` that the same agent declares in `mcp_servers`. Claude Managed Agents is in beta (header `managed-agents-2026-04-01`).